A research coordinator gets literature summaries from a single AI agent. With human assistants he always had a second person proofread, and he asks whether the same arrangement makes sense for agents.

It often helps, says Anthropic's article "Building effective human-agent teams," just as it does with humans. One agent gets the job of doing the task, and another agent gets the job of checking the first agent's work. The article notes that this is often called the "Doer-Verifier" agent harness. It appears under the lesson on building trust over time, and one of Anthropic's listed practices is telling the agent to use a "verifier" agent to check its work as part of the task. The coordinator would keep his summarizing agent as the doer and instruct it to have a verifier agent check each summary.